**Glossary for operators of self-hosted Claude Managed Agents**

**Claude Managed Agents.** The product that runs Claude as an autonomous agent: you define an agent, open a session, and exchange events with it as it works. The self-hosted form runs on your infrastructure and doesn't require earlier use of Anthropic's hosted service.

**Deployment.** One or more servers, the database they use, and your sandboxes, taken together.

**Server (`cma-server`).** The program that serves the API, drives the agent loop, stores agents, sessions, and each session's history, and makes a model call whenever the agent needs one. Running an agent's shell or file tools is never its job.

**Database.** The place where the server stores its data. It is PostgreSQL, version 16 or later. A server with no database holds its data in memory and loses it on restart.

**Worker.** A program that polls the server, takes work from it, and executes the agent's shell and file tools in your sandboxes. It comes in two forms: an `ant beta:worker` command or an SDK worker.

**Application.** Your own code or script inside your network, which talks to the server through the SDK or the `ant` CLI.

**Inference provider.** The destination of each model call that the server sends. You configure it, and the default is the Claude API.

**Console.** A webpage found at your server's address. People sign in through your identity provider, then create agents and run sessions.

**Admin CLI (`cma-server-admin`).** The tool that creates environments along with their environment keys. It runs on Linux (x86-64 and Arm) and on macOS with Apple silicon.